If a superintelligence appeared tomorrow, would it reason through every subscription cancellation from scratch? Aaron Dignan, Rocket Money's VP of Product & AI, thinks it would almost certainly write code to automate the task instead. From that thought experiment he concludes that teams should act as though such intelligence already exists and build to match, rejecting both a total bet on agents and a purely programmatic system. He calls this approach, which underlies Rocket Money's financial agent Rowan, "third way engineering."